# Triage: will this client work with a Managed Agents vault credential?

Before storing a key as an `environment_variable` credential in Claude Managed Agents, check what the client does with it. Sandbox code holds only an opaque placeholder, and the real value is inserted at egress, after the request has left the sandbox. (Self-hosted sandboxes do not support this credential type.) The credential's `injection_location` selects header, body or both.

| The client... | Result | Action |
|---|---|---|
| Copies the key into a header | Works on allowed hosts | Create with `{"header": true}` |
| Puts the key in a form or JSON field | Needs body injection | Enable `body` |
| Validates the key's format locally | May fail at startup | Recognize the placeholder as the cause |
| Signs requests with the key | Rejected by the service | Substitution cannot fix the signature |
| Trades the key for a token | Token is exposed | Exchange it yourself |

**Header clients** are the common case, and header-only is the narrower setting. Bodies expose more because they are often built from content the agent is handling.

**Body clients** fail with a Console-created credential, which starts header-only. Tick body injection in the Console form, or `POST` the credential with `{"injection_location": {"body": true}}`.

**Validating clients**, such as a CLI that expects a key beginning with `sk-`, inspect the placeholder and can refuse it before any network call.

**Signing clients**, AWS SigV4 for example, compute the signature from the placeholder instead of the secret.

**Exchanging clients**, such as those using an OAuth client-credentials grant, receive a session token back. Substitution is outbound only, so nothing redacts that token in the sandbox. Perform the exchange in your own code and vault the token it returns.